**Update, restart, new session**

Updating the Claude Desktop app, restarting it, and then starting a new local session in the Code tab is the remedy when a Claude Code mod's colors are missing because the installed version is old. A mod is a plugin that runs your code inside Claude Code, and changing Code tab colors with one needs Claude Code v2.1.324 or later in that tab. There is one more step for a mod that Claude wrote: request it again from the new local session.